The crm-autopilot skill in Anthropic's small-business plugin tells Claude to quote a customer's objection verbatim when extracting it from a sales call transcript. Its reason is that a paraphrase loses what made the objection useful. The skill contrasts two versions: "It's not the price, it's that we'd have to shut down the floor for two days" is a specific problem the owner can solve, while "Had concerns about implementation" is not.